**Watching background sessions with Notification hooks**

With agent view open in a terminal, Claude Code can run a `Notification` hook when a background session changes state. A session that ends, in success or failure, triggers `agent_completed`, which never fires without agent view open. A session that begins waiting for you triggers a second type. That type also covers two terminal prompts after roughly six seconds without typing: auto mode's notice on classifier request charges, and, from v2.1.248, an agent team teammate's question about terminal setup. Its name is `agent_needs_input`.